# Dialogue: laying out workspaces for ZDR on the Claude API

An organization admin and an engineer discuss a company that has Legacy ZDR and will offer zero data retention (ZDR) to its own customers, the end customers.

**Admin:** How many workspaces does this take?

**Engineer:** Three. For the models our Platform Zero Data Retention terms cover, eligible end customers' requests use a workspace with ZDR, and ineligible end customers' requests use a different one with 30-day retention. Our own usage lives in a third.

**Admin:** We've talked about adopting Enterprise Frontier Safeguards. Does that change the third one?

**Engineer:** It does. Our usage would go in a separate organization, which saves moving that traffic twice. We shouldn't create the organization yet, though. It might start without Legacy ZDR, so we plan it with the account team first.

**Admin:** What happens when I accept the terms in the Verification Portal?

**Engineer:** Since we have Legacy ZDR, our workspaces get access with ZDR to the covered models. Once that access is on, it isn't limited to the workspace we meant for eligible customers. Any workspace in this organization without 30-day retention is included, and so is the Default Workspace.

**Admin:** So an ineligible customer's request could get ZDR by accident.

**Engineer:** Which is why the 30-day retention workspace must be ready before their requests reach these models.

**Admin:** One of our eligible customers offers Claude to its own customers. Does all of its traffic go in the ZDR workspace?

**Engineer:** No. ZDR is available only for that company's internal use. Everything else it sends is routed through the 30-day retention workspace.